A deny rule written for `legacy/` matches the path of a symlink and not the path it points to. That leaves a gap when `legacy/$system`, the code-modernization plugin's location for legacy code, is a link to a large repository that stays in place elsewhere. Closing the gap takes a second `Edit` deny rule on the real target, written as `Edit(//real/path/**)`. The plugin's modernize-preflight command requires this extra coverage in Check 7, its check of whether the legacy code is protected from edits.